**`group.session_id` in the Claude API token usage report**

`group.session_id` identifies the Claude Managed Agents session that incurred a row's usage in responses from Get Token Usage By Dimension (`GET /v1/organizations/analytics/usage`). The value looks like `sesn_0187kPDyNCwibNNvfaPEApCJ`. It is filled in only when `session_id` is in `group_by[]`, and usage that happened outside a managed session has a null value. This Claude API endpoint is in beta and is not available to organizations with HIPAA readiness enabled.

```bash
curl -G https://api.anthropic.com/v1/organizations/analytics/usage \
    -H 'anthropic-version: 2026-10-21' \
    -H 'anthropic-beta: analytics-usage-cost-2026-08-24' \
    -H "Authorization: Bearer $ANTHROPIC_API_KEY" \
    -d 'starting_at=2026-09-01T00:00:00Z' \
    -d 'group_by[]=session_id'
```